**Swapping provisional text for final text in Python**

Live preview text in Claude Managed Agents (beta) may be only a prefix of the reply, since the server can shed deltas under load. A client therefore removes its in-progress snapshot and shows the complete version when it comes. With the Python SDK, `previews.pop(event.id, None)` takes the snapshot out of your ID-keyed map, yielding `None` if nothing was stored, and `accumulate_managed_agents_event` substitutes the record. The trigger for this swap is the buffered `agent.message` event.

```python
if event.type == "agent.message":
    final = accumulate_managed_agents_event(previews.pop(event.id, None), event)
```